Sponsor review, in the publication policy of Anthropic's clinical-trial-protocol skill, is the step in which the trial's sponsor reads a manuscript to ensure accuracy and protect confidential information. The skill leaves the review period as a placeholder, "[X] days", to be specified in each preliminary protocol, and gives 30-60 days only as an example. The sponsor may also request delays for patent filing or confidentiality.